The `attribution` setting was added in Claude Code 2.0.62 on December 9, 2025, to let users customize the bylines on commits and pull requests. It deprecated the older `includeCoAuthoredBy` setting. Three days earlier, Claude Code 2.0.60 (December 6, 2025) had started including the model name in "Co-Authored-By" commit messages.